Sofia's firm resells Claude access to other companies, and she is scripting their registration with the Claude API. Some records list a company, some list only her firm's internal account code, and she isn't sure whose name, if any, has to be sent.

On the beta Create User Profile endpoint (`POST /v1/user_profiles`), `name` is optional for all profiles. When sent, it holds the real-world name of the company or individual that the profile represents, in 1 to 255 characters. For a profile with `access_type` set to `passthrough`, which identifies a company the platform resells Claude access to, `name` is that company's name where known.

```json
{ "access_type": "passthrough", "name": "Northwind Robotics" }
```

Where Sofia doesn't know the customer's name, she can leave the field out.